**Capacity planning note: adding a US-pinned Claude Managed Agent**

Our team plans to launch an agent on Claude Managed Agents with `inference_geo` set to `"us"` in its model configuration, alongside existing Messages API traffic. That value keeps model inference on US-based infrastructure; the only alternative is `"global"`. Four points affect the plan.

**Agent spend.** The pin determines pricing for sessions that run the agent. Their model requests are billed at 1.1x the standard rate, the same multiplier that the Messages API uses for US-only inference on Claude 4.6 and later models.

**Committed throughput.** We hold a Priority Tier commitment, measured in tokens per minute (TPM). The multiplier changes how consumption is counted against it: a token consumed with `inference_geo: "us"` removes 1.1 tokens from committed TPM. A US-only workload of 300,000 tokens therefore draws down 330,000 before any other multiplier is considered. Other pricing multipliers, prompt caching among them, influence the burndown rate in the same manner.

**Rate limits.** Leaving our other traffic on `"global"` does not isolate it from US-only traffic. Claude API rate limits are shared across all geos, so we size for the combined load.

**Long prompts.** One service sends large documents to Claude Haiku 5.5. For that model, prompts above 100,000 tokens are priced at higher long-context rates. If the service switches to `"us"`, the 1.1x multiplier stacks on those higher rates, so the estimate must begin from the long-context prices rather than the base ones.

| Item | Effect of `"us"` |
| --- | --- |
| Pinned agent's model requests | 1.1x standard rate |
| Priority Tier TPM | 1.1 drawn per token |
| Rate limits | Shared with `"global"` |
| Claude Haiku 5.5 prompts over 100,000 tokens | 1.1x the higher prices |